`kind: "binary"` on an entry of the `metrics` list in `_state.json` influences which metric a `/claude-api build-eval` report treats as its headline when evaluating a Claude app. The first entry with that kind wins. When no entry is binary, the first entry of the list is used. The headline is what the Summary tab, the lite report, the trajectory file and `--verify` all track. Put the metric that matters at the top, ahead of something like a format check whose score never changes.